**The `search_query` parameter of the `wolfram_alpha` tool**

`search_query` is the required string parameter of the `wolfram_alpha` tool in the Claude Cookbook Wolfram Alpha recipe (April 3, 2024), which uses the Python `anthropic` SDK and sets the model to `claude-haiku-5-5`.

```python
"properties": {
    "search_query": {
        "type": "string",
        "description": "The query to send to the Wolfram Alpha API.",
    }
},
"required": ["search_query"],
```

Claude writes the value itself from the user's message. In the example output it trimmed "Calculate the square root of 1764." down to "square root of 1764", while it sent "What is the distance between Earth and Mars?" unchanged.